**Claude Code 2.0.0: what it added and removed**

Claude Code 2.0.0 came out on September 29, 2025. It added a native VS Code extension and the `--agents` flag, which adds subagents dynamically. `/rewind` rewound a conversation to undo code changes, and `/usage` displayed plan limits. Tab toggled thinking, with the choice sticking across sessions, and Ctrl-R searched history. One command left in this version: `claude config` was unshipped.